**My "sign in with Claude" token response has no `id_token`. Why?**

Check whether the granted `scope` contains `openid`. For signing in with Claude (beta), the token response carries `id_token` only if `openid` is among the scopes. Put it in the `scope` parameter of your authorization request, for example `openid email`.

The missing field matters because nothing else in the response tells you who the person is. `access_token`, `token_type`, `expires_in` and `scope` don't identify anyone, and neither does a refresh token. The ID token, a signed JWT holding claims about the person's Claude account, is the single field that does. The `email` and `profile` scopes also depend on `openid`, since they add the address and name to that token.